**Adding cleanup without losing retryable exits**

Cleanup that runs whether the hook succeeds or fails, and that cannot set the hook's exit status by failing itself, fits in the same line that maps transient failures to exit 1:

```bash
trap 'rc=$?; your-cleanup-command || true; [ "$rc" -eq 0 ] || [ -n "${PERMANENT:-}" ] || exit 1' EXIT
```

Substitute your own commands for `your-cleanup-command`, each immediately following `rc=$?;` and closed by `|| true;`. The pattern is for the shell `spawn-runner` hook that launches on-demand runners in Claude Code self-hosted environments, a public beta for Team and Enterprise plans. Everything goes in one line because another `trap ... EXIT` would override the earlier one.